Roughly an hour into indexing a city council's meeting archives, an agent goes quiet for a few minutes and then carries on. The developer finds nothing in the client's events to explain the gap and starts hunting for a timeout to raise.

There is none to find. In self-hosted Claude Managed Agents on Kubernetes and Docker Compose, a sandbox, the environment where the agent runs its tools, stops after about 1 hour even in the middle of a turn, and no setting changes this limit. The turn isn't over: it continues in a new sandbox. The replacement usually starts within about 2 minutes on Docker Compose and 6 minutes on Kubernetes, which accounts for the pause. The client gets no event for the switch.

For the archive tool, this means a short silence near the one-hour mark is expected, and the client can't rely on an event to detect the handover.